When one database role runs migrations and another runs the servers, self-hosted Claude Managed Agents has to be told the servers' role at each upgrade. Otherwise the servers may lack the privileges on new tables that starting requires. The value to enter is the servers' role, and it goes into the new release's files: under `store.migrate_grant_to` in `compose.config.yaml` for Docker Compose, or under `migrate.grantTo` in the server values file for Kubernetes.